"Meeting Links vs Embedding" (`use-cases/meeting-links-vs-embedding.md`) is a guide in the `zoom-general` skill of the partner-built Zoom plugin in anthropics/knowledge-work-plugins. It helps choose between distributing a meeting's `join_url` and embedding the meeting with an SDK. For the embedding route, the same use-case index offers "Embed Meetings" for apps in general, "Web SDK Embedding" for browser-based web apps, "Electron Meeting Embed" for Electron desktop applications, and "React Native Meeting Embed", which embeds the Meeting SDK into React Native apps.